**What is Claude for Financial Advisors, in plain terms?**

Claude for Financial Advisors is an Anthropic offering for advisory firms. It connects Claude to the tools a firm already runs on. The product comes with ready-made workflows for four kinds of work: meeting prep, follow-ups, CRM updates and compliance checks. CRM here means the firm's customer relationship management system. Anthropic presents the offering in an on-demand webinar titled "Inside Claude for Financial Advisors," which walks through how it works and how a firm can get started.